**Reproducing a channel's claude.ai configuration in code**

A developer copying what an owner chose on a channel's page (Organization settings > Claude Tag in claude.ai) can map each label to a field of the beta Claude Tag API, which only Claude Enterprise organizations can use:

- How Claude participates: `reply_mode`
- How should Claude work in channels with guests: `guest_policy`
- Environment: `environment_id`
- Model: `model`
- Enable Claude Tag in this channel: `enabled`, a boolean